Priya, who teaches an evening course for working developers, found a folder of Anthropic materials on choosing between models and wondered whether she could file a pull request fixing a typo and rely on the folder for future terms. The file she had opened was the eval-audit-and-sweep skill, stored at `.claude/skills/eval-audit-and-sweep/SKILL.md` inside the `rightmodel` folder of the GitHub repository anthropics/cwc-workshops. It describes itself as an example exercise for the "Picking the Right Model" workshop at the Code with Claude conference. The folder's README labels its contents as workshop materials that are not maintained and not accepting contributions. Her typo fix therefore has no route in, and she should treat the skill as an example built for that workshop, without expecting updates to it.